**Will the Compliance API show me each edit and comment in a Claude doc, and what's inside a Claude Data dashboard?**

No on both counts. The Compliance API records Claude artifacts made in conversations and in the Artifacts tab at the artifact level. For docs, it records events for the doc itself, but activity inside a doc, like edits and comments, isn't recorded yet. For Claude Data artifacts, such as dashboards and data stories built from the Data template, it records when they are created, viewed, edited, or deleted, but it doesn't include their content. You can learn that a dashboard was edited without seeing what it contains.